One extra model gets a chance, chosen by the category of the safety classifier's refusal, and whatever that model returns is final, even a second refusal. You don't maintain the mapping from category to model; Anthropic sets it for each requested model and can revise it. The cost of this convenience is control, since there's no entry on which to put settings for the second model, and only a list of named models gives you that. On the Claude API this mode is default routing, requested with `"default"` as the `fallbacks` value in the `server-side-fallback-2026-07-01` beta.